Before putting data on Claude Platform under its own key, a team should go through Anthropic's list of features that get turned off or changed, keeping in mind that the list isn't exhaustive. An unlisted beta or research preview feature shouldn't be assumed to be protected, because it might fall outside the key's coverage. Both cautions apply to customer-managed encryption keys (CMEK).